**First time building on the Zoom Apps SDK. What's the very first call my app should make, and what do I get back from it?**

Begin with `config()`. The zoom-apps-sdk skill in the partner-built Zoom plugin, found in Anthropic's knowledge-work-plugins repository, says every Zoom App starts there, passing a `capabilities` array that lists all the APIs the app will use, plus a `version`:

```javascript
import zoomSdk from '@zoom/appssdk';

const configResponse = await zoomSdk.config({
  capabilities: [
    'getMeetingContext',
    'getUserContext',
    'shareApp',
    'openUrl',
    'authorize',
    'onAuthorized'
  ],
  version: '0.16'
});
```

The response has three fields. `runningContext` says where the app is running, for example `'inMeeting'`. `clientVersion` holds the client version, shown in the skill as `'5.x.x'`. `unsupportedApis` is an array of the APIs that the user's client version doesn't support.